The Programs page of the Claude Console, at platform.claude.com/settings/programs, is where eligible enterprise organizations on Claude Platform accept the terms that give them both Enterprise Data Controls and Enterprise Frontier Safeguards. Enterprise Data Controls, which lets an organization turn off Anthropic Human Review on Anthropic-managed storage, is in beta. It is available under the organization's agreement with Anthropic, such as the Internal use only terms, the Commercial Terms of Service, and the Service Specific Terms.